Traffic to a travel company's Model Context Protocol (MCP) servers spikes every holiday season. The site reliability engineer has notes on response times and on spreading load over more instances, and she wonders how those notes could reach the people who work on how MCP messages are carried.

The MCP Enterprise Interest Group (Enterprise IG) offers that route. It collects transport-level needs for enterprise support, meaning non-functional requirements such as latency and horizontal scaling, bundles them, and provides them as input to the Transports WG, the Working Group for MCP transports.

She can write up her experience as a use case or problem statement in GitHub Discussions or a Discord thread. The Enterprise IG's requirements are non-binding input, and any concrete specification change is driven through a Working Group.